An arbitration advocate is preparing a rebuttal and wants it to stay consistent with her opening without sounding like she copied it.

The brief-section-drafter skill in Anthropic's claude-for-legal GitHub repository draws the line between echoing and repeating. Consistency with prior submissions is good, because it reinforces the theory of the case and makes the record coherent.

Echoing means using the same key terms, the same framing of the central issue, and the same characterization of the other side's theory. What to avoid is lifting whole sentences, re-using distinctive phrasings so often that the tribunal notices, or repeating an argument verbatim without advancing it.

The skill warns that "A rebuttal that sounds like a re-read of the opening loses ground." It tells Claude the draft should advance the argument, not restate it, so the advocate's rebuttal keeps her vocabulary while moving the case forward.